A data analyst trying out a demo shop loads a file in which one row is missing a field. Should the whole load halt, skip the row silently, or keep the usable half? For tinyshop, the sample shop in Anthropic's claude-cookbooks repository, rule 26 of `RULES.md` rejects all three. An import never stops on a bad row and never takes part of one. It reports the line number and the reason, and carries on. A row with too few or too many fields counts as a bad row, so her incomplete row should be left out entirely and reported while the import continues.

Shipping follows a similar pattern. Under rule 17, shipping a batch never fails on an unknown order id, and it reports the id instead.